Spending less time checking each step and more time deciding what the work should be is the shift Anthropic associates with Claude Fable 5. The approach has three parts: describe the situation, reach agreement on what a strong final result looks like, and let the model get on with it. Anthropic's July 16, 2026 article on using the model in Claude Cowork likens this to collaborating with a highly capable colleague.